An island ferry operator runs a Go trip helper whose tools are listed as `anthropic.ToolUnionParam` values. The developer wants `claude-sonnet-5-6` to be able to consult `claude-opus-5-6` on awkward connections, and tries to slot this into the existing request code.

The Claude API feature for this is the advisor tool. It is in beta, so Go code reaches it through the beta namespace. Four pieces change together: the method is `client.Beta.Messages.New`, the parameters are `anthropic.BetaMessageNewParams`, `Tools` holds `anthropic.BetaToolUnionParam` values, and `Betas` carries the advisor constant.

```go
response, err := client.Beta.Messages.New(ctx, anthropic.BetaMessageNewParams{
    Model:     "claude-sonnet-5-6",
    MaxTokens: 4096,
    Tools: []anthropic.BetaToolUnionParam{
        {OfAdvisorTool20260301: &anthropic.BetaAdvisorTool20260301Param{
            Model: "claude-opus-5-6",
        }},
    },
    Messages: []anthropic.BetaMessageParam{
        anthropic.NewBetaUserMessage(anthropic.NewBetaTextBlock("Plan a two-island day trip")),
    },
    Betas: []anthropic.AnthropicBeta{anthropic.AnthropicBetaAdvisorTool2026_03_01},
})
```

The advisor model must be >= the executor (the top-level model), since invalid pairs return 400.